# Naming conventions compared: the Anthropic Python SDK

Several kinds of names in anthropic-sdk-python follow different rules, according to the repository's `CLAUDE.md`. An "async twin" is the asynchronous counterpart of a synchronous method or function.

| Kind of name | Rule | Example |
|---|---|---|
| Method on an `Async*` class | Same name as the sync method | `AsyncAnthropic.close()`, not `aclose()` |
| Method named by an outside protocol | `aclose` appears only here | `httpx2.AsyncByteStream` |
| Async twin beside a sync function | `async_<name>` | `to_httpx_files` and `async_to_httpx_files` in `_files.py` |
| New helper telemetry tag | Hyphenated lowercase | Produced through `helper_header("<tag>")` |
| Renamed exported symbol | Old name kept as an alias | `UserLocation = UserLocationParam` |

Methods and functions are treated differently. A method keeps its name because it lives on a separate `Async*` class, and the `a<name>` pattern is not used. Two functions sitting side by side in a module are told apart by the `async_` prefix.

The last two rows concern names that something outside the code depends on. Tags fill the `x-stainless-helper` header, come from the `StainlessHelperHeaderValue` Literal shared with the other SDKs, and are appended by `merge_headers` when header layers are combined. Telemetry matches on them, so an existing tag must not be renamed. Exported symbols are imported by name, so removing or renaming one would make a user's import fail. For symbols there is a way to rename safely, which is to keep the old name as an alias of the new one, as `types/web_search_tool_20250305_param.py` does for `UserLocation`.